**Q: I adapted the Bedrock GitLab job for Google Cloud's Agent Platform and kept `CLAUDE_CODE_USE_BEDROCK: "1"`. Is that fine once Google auth works?**

Swap it out, because that variable belongs to the Amazon Bedrock job. The example job that runs Claude Code on Google Cloud's Agent Platform is named `claude-vertex`, and it sets three job variables:

```yaml
variables:
  CLOUD_ML_REGION: "us-east5"
  CLAUDE_CODE_USE_VERTEX: "1"
  ANTHROPIC_VERTEX_PROJECT_ID: "$GCP_PROJECT_ID"
```

Two of the names say `VERTEX` even though the provider is called Agent Platform. `CLOUD_ML_REGION` is the Agent Platform region, and `us-east5` is an example value. `ANTHROPIC_VERTEX_PROJECT_ID` takes its value from `GCP_PROJECT_ID`, the CI/CD variable holding your Google Cloud project ID. Claude Code for GitLab CI/CD is in beta.